Across the Opus, Sonnet and Haiku families, strict tool use (`strict: true` on a Claude API tool, which holds inputs to a JSON Schema) works with thirteen models. Opus: `claude-opus-5-6`, `claude-opus-5-5`, `claude-opus-5`, `claude-opus-4-8`, `claude-opus-4-7`, `claude-opus-4-6` and `claude-opus-4-5-20251101`. Sonnet: `claude-sonnet-5-6`, `claude-sonnet-5-5`, `claude-sonnet-5` and `claude-sonnet-4-6`. Haiku: `claude-haiku-5-5` and `claude-haiku-4-5-20251001`. Separate structured outputs guidance exists for Claude 5.5 and earlier models.